**An accented name that becomes two values**

Type `Café` with a precomposed accented letter in one system and with a combining accent in another, and the Claude Admin API's beta project tag endpoints count them as two values. Capitalization splits values too, so `emea` and `EMEA` differ. Tag key names are held to the same standard: what appears in `tags` has to equal the key's `key`, case included. This is the exact match rule for tag key names and values.